Kwame is building the preferences screen of a Linux kiosk app. Users should be able to adjust sound and picture, try their audio equipment, and pick hardware and a backdrop. The Zoom Video SDK for Linux separates this into settings helpers and device classes, as listed in the Zoom plugin's API reference.

The settings helpers are `IZoomVideoSDKAudioSettingHelper` for audio settings, `IZoomVideoSDKVideoSettingHelper` for video settings and `IZoomVideoSDKShareSettingHelper` for share settings. A fourth class in that group, `IZoomVideoSDKTestAudioDeviceHelper`, is for audio device testing, which matches Kwame's test button.

The device classes represent the things being chosen. `IZoomVideoSDKCameraDevice` is a camera, `IZoomVideoSDKMicDevice` a microphone and `IZoomVideoSDKSpeakerDevice` a speaker. `IVirtualBackgroundItem` is a virtual background item and sits in the same device group, although its name lacks the `IZoomVideoSDK` prefix that the other three carry.